The billing email address of a Claude Team plan organization is where its invoices are sent. Changing it, or adding more billing email addresses, is done by sending a request to Anthropic's Support team. An organization Owner must authorize the change. If the request is for additional invoice recipients, the account Owner must be copied on it. After approval, every future invoice goes to the new address or addresses.